A bootcamp student is following the setup instructions for Zoom's example customer-calling app and cannot find the settings template that they mention. She assumes that her clone is incomplete.

The mismatch may be in the project itself. The Zoom plugin, a partner-built Claude plugin, reviewed Zoom's CRM-Sample (https://github.com/zoom/CRM-Sample) in a phone skill reference file and found that the sample's README referenced `.env.example` while the repository actually provided `.env.sample`. The two names differ only after the second dot:

```
README referenced:    .env.example
Repository provided:  .env.sample
```

She should look for `.env.sample` rather than `.env.example`. The plugin's review lists this among the contradictions and drift issues it found, and it records the environment keys observed in the sample as `ZOOM_CLIENT_ID`, `ZOOM_CLIENT_SECRET`, `NEXTAUTH_URL` and `NEXTAUTH_SECRET`.